`compartment_id`, the encryption compartment identifier in the Claude API's beta `BetaWorkspace` object, has an extra role on Claude Platform on AWS. There, an organization's own customer-managed encryption key (CMEK) is validated against the Workspace's own `compartment_id` at the moment it is attached, and no separate validation value exists. If the key policy uses the compartment condition, add this value to the policy before attaching the key. For organizations that aren't on Claude Platform on AWS, the required key configuration in the CMEK integration guide includes a separate value used during key validation.